An idle check-in is a turn that Claude Code starts by itself during an active `/goal`, the command that keeps Claude working toward a completion condition. It happens in interactive sessions only. When a check-in about running background work is due and the session is sitting idle, Claude Code delivers it without waiting for the user's next prompt. Should the background work have stopped without reporting a result, Claude Code asks Claude to continue toward the goal. Idle check-ins require Claude Code v2.1.236 or later.